**Q: Someone on our hold list quit last month. How does the claude-for-legal hold tool deal with that?**

During a refresh, the litigation-legal plugin's legal-hold skill flags any custodian (a person under the hold) who has left the company since the last refresh as a preservation action item. It records the departure in the matter's `history.md` as a separate entry requiring action.

The reason is that a notice to the individual is not enough. The departing employee's files and email archive need to be preserved at the IT level. The skill raises the flag so that IT can preserve the material at system level, but it does not reach into systems or enforce preservation itself.